**One worker, one mentor, no helpers**

For a library's lending system, a developer wants a single agent that writes all the code itself and only asks a mentor model for input on big choices.

Claude Managed Agents (beta) calls that mentor an advisor, set in the `multiagent` block. With the `multiagent_20261001` type, sending only `advisor` leaves `subagents` (delegating tasks to other agents) and `workflows` (background runs of many agents) at their defaults, and both default to enabled. A solo agent needs both disabled. In the Python SDK:

```python
agent = client.beta.agents.create(
    name="Lending backend engineer",
    model="claude-sonnet-5",
    system="You implement backend features end to end. Consult the advisor before major backend design decisions.",
    multiagent={
        "type": "multiagent_20261001",
        "advisor": {"type": "enabled", "model": "claude-opus-5-6"},
        "subagents": {"type": "disabled"},
        "workflows": {"type": "disabled"},
    },
)
```

Here `claude-sonnet-5` does the work and consults `claude-opus-5-6`. Neither this type nor advisor models are available on Amazon Bedrock.